Making a Claude model callable in Microsoft Foundry means deploying it from the model catalog. With the **New Foundry** toggle on, the path is **Discover** > **Models** > the model's card > **Deploy** > **Custom settings**; after filling in the settings, a final **Deploy** starts provisioning. Don't look for separate listings per hosting option, since a model is listed once. The first time you deploy Claude, you also have to subscribe to the Azure Marketplace offer. That involves reading the Marketplace terms and picking an industry, and the button that completes it is **Agree and Proceed**.